**Timeline: Fiona Fung's account of changing software processes**

**Early 2000s.** Fiona Fung began her career working on Visual Studio, when software shipped on CD-ROMs with hard manufacturing deadlines.

**Online distribution.** Once software could be distributed online, she recalled, teams moved toward shipping updates continuously.

**Joining the Claude Code team.** When Fung first joined, the team wrote a six-month roadmap, in keeping with the old norm of spending more time pre-planning because coding time was expensive.

**Month three of that roadmap.** The plan was already out of date. Fung attributed this to Claude Code itself, because of which so many things had changed.

**The switch to agentic coding.** When the Claude Code team began using agentic coding as its default, a lot of its existing processes stopped working. Fung's explanation was that people put a process in place to close a gap or make something work better, and that obsolete processes rarely go away by themselves after the gap has closed. The team rewrote its norms for planning, context gathering, code review and team makeup. Among the new habits was asking, whatever the question at hand, "Is there a way to automate it?" Fung's morning summary of customer feedback channels was one example: a manual ritual became something Claude produced automatically in the background.

**Code w/ Claude SF 2026.** As Director of Engineering for Claude Code and Claude Cowork, Fung walked through how the team's processes and structure had changed. She described the present moment as another change in the way of working, this time around the time and people it takes to write software.